A data analyst is about to release a Claude Code plugin for cleaning survey exports. He wants to go through the install the way a user would, and to learn whether last night's edits broke anything.

The install rehearsal uses a local marketplace, a JSON catalog on his own machine that lists the plugin. He creates it, then adds it from his shell:

```bash
claude plugin marketplace add ./path-to-marketplace
```

Next he installs the plugin from that marketplace and starts a Claude Code session to confirm it loads.

For the second worry, there is a separate command that applies only if the plugin has an eval suite. Running `claude plugin eval` in the shell catches regressions when the plugin changes. Without such a suite, he skips that step.